An example agent needs an environment to act on, but the Claude Cookbook's "Cost Optimization on the Claude API" notebook avoids standing up production infrastructure. It imitates a real backend for its Acme Insurance claims adjuster agent with synthetic records of claims, repair parts, damage photos and prior claims. Python's `csv.DictReader` loads them from `claims.csv`, `repair_parts.csv`, `damage_photos.csv` and `prior_claims.csv` in the `assets/` directory. Photos, for instance, are grouped by claim:

```python
PHOTOS = {}
with open("assets/damage_photos.csv") as f:
    for r in csv.DictReader(f):
        PHOTOS.setdefault(r["claim_id"], []).append(r)
```